**Q: My MCP client has a valid token, but the server answered one call with `insufficient_scope`. Is that a dead end?**

Usually not. The Model Context Protocol (MCP) authorization specification, version 2026-07-28, which covers HTTP-based transports, expects clients to meet scope-related errors at two points: during initial authorization, and at runtime, where the error is `insufficient_scope`. A runtime error looks like this:

```http
HTTP/1.1 403 Forbidden
WWW-Authenticate: Bearer error="insufficient_scope",
                         scope="files:write",
                         resource_metadata="https://mcp.example.com/.well-known/oauth-protected-resource",
                         error_description="File write permission required for this operation"
```

Your client SHOULD react in one of two ways. It can request a new access token with an increased set of scopes, which is called the step-up authorization flow, or it can handle the error in some other appropriate way.